The `us.` at the start of an Amazon Bedrock model ID such as `us.anthropic.claude-sonnet-4-6` is a cross-region inference profile prefix. When you configure Claude Code with IDs like this one, the prefix is not fixed: adjust the ID if you use a different region prefix or application inference profiles. AWS GovCloud regions have their own prefix, `us-gov.`, which you use there in place of `us.`.